Background price audits worked well on message threads in a bookstore's inventory assistant until the developer added a server tool to `tools`. Now some audit results bounce with a 404.

The audits are async tool calls, which send a running result while work continues and a late result afterward. On a message thread in the Claude Messages API, expect a 404 error with the code `thread_not_found` in two server-related cases:

* A running result or a late result follows a response with an unfinished server tool call, MCP connector call, or run of Claude's code.
* A late result follows a response that ended the turn, and the thread's `tools` has a server tool.

In the second case, the server tool's presence in `tools` is the condition. The app recovers by replaying its own copy of the conversation in a new create request that includes the result.